Wei wrote a provisioning job that registers a plugin source for Claude Code and then searches the printed sentence for the word "added". The check feels fragile, and she'd prefer output that a program can parse.

`claude plugin marketplace add`, the shell command that adds a marketplace (a place Claude Code installs plugins from), has a `--json` flag for this. It prints whether the command succeeded, and its message, as one JSON object on the last line of stdout. Her job reads that last line:

```bash
claude plugin marketplace add your-org/your-marketplace --json | tail -n 1
```

Two conditions apply. The flag requires Claude Code v2.1.287 or later, so Wei checks the version on her build machines. It also has no effect with `--claudeai`, the flag that adds a marketplace hosted on claude.ai, so that case can't rely on the JSON line.